Records of Anthropic personnel accessing your data exist for a defined set of covered data, and on Claude Platform that record does not extend to data in a bucket your organization owns. An administrator who has moved a workspace to customer-owned storage, which the beta Enterprise Frontier Safeguards (EFS) offering requires, should expect no entries about that bucket's data. The feature that generates these records of personnel access is called Access Transparency.